**Learning outcomes of AI Fluency for Scientists**

AI Fluency for Scientists, a Claude Academy course in beta, sets out three abilities that learners will have when they finish. The first is getting help with the analysis of sensitive data without sharing that data. The second is asking for answers that can be checked, with the code, the assumptions and the sources shown. The third is handing off an entire workflow and testing whether the result can be trusted.